Marta maintains a desktop tool that launches Claude Code from a TypeScript app. When she inspects the running process, her app's whole inline configuration appears among its command-line arguments, and she would like it to arrive another way.

Version 0.3.345 of the Claude Agent SDK for TypeScript added a value for this:

```ts
settingsDelivery: 'initialize'
```

With it, the SDK sends inline `settings` and `sandbox` to Claude Code once it has started, and not on its command line. It needs Claude Code 2.1.327 or newer.

The same release deprecated leaving `settingsDelivery` unset, because a future release defaults to `'initialize'`. If some of Marta's users run an older Claude Code, her app must either update it or set `settingsDelivery: 'argv'` before that default changes.